Customer-managed encryption keys (CMEK) are offered in two places: Claude Enterprise plans and the Claude Platform. In both cases, availability extends to eligible organizations. An organization that qualifies can provision a key in its own AWS KMS, Google Cloud KMS, or Azure Key Vault and have Anthropic encrypt certain Claude data with it instead of with Anthropic's default encryption.